A shell script that exchanges events with a Claude Managed Agents session through the `ant` CLI should read them with `ant beta:sessions:events stream` and write them with `ant beta:sessions:events send`, opening the stream first so early events are not missed. The attach command is the wrong tool for this job: apart from its `--web` browser mode, an interactive terminal is required by `ant beta:sessions connect`.